**Q: So I ran `/autofix-pr` in Claude Code and got something about Microsoft Entra ID and "Conditional Access." I have no idea what to do with that. Any pointers?**

Take it to an administrator. Ask your GitHub Enterprise or Microsoft Entra ID administrator to allow Claude in that Conditional Access policy, and run the command again after the change.

Before creating a cloud session, Claude Code checks Claude's access to the repository on GitHub. Here the policy from your organization's identity provider blocked that access, so Claude Code stopped and printed:

```text
Your GitHub organization's identity provider (Microsoft Entra ID) has a Conditional Access policy that is blocking Claude. Ask your GitHub Enterprise or Entra ID admin to allow Claude in that policy.
```